Screens in a shopping centre get their slides from a small service that reads the Claude API's server-sent events (SSE) directly, with no SDK. Its author wrote a forgiving parser that closes open brackets and guesses the rest, and half-finished slides now reach the screens.

The slide tool sets `eager_input_streaming: true`, so its input arrives unvalidated as `input_json_delta` events between `content_block_start` and `content_block_stop`. A raw SSE or cURL client should join the `partial_json` fragments, parse them strictly with `JSON.parse`, and then validate the result against the tool's schema:

```js
const raw = fragments.join("");
const input = JSON.parse(raw);   // strict: throws on invalid JSON
const ok = matchesSchema(input); // the service's own schema check
```

The tool runs only if both steps pass and `stop_reason` is `"tool_use"`. When parsing or validation fails, the client still holds the `tool_use` block and returns the raw text as an error `tool_result`.